**Q: Which `dotnet new` template and which `using` lines does a first Claude program take? I'd like the whole file, please.**

The Claude API C# quickstart uses a console project, created with `dotnet new console -n ClaudeQuickstart`. Change into `ClaudeQuickstart`, add the Anthropic C# SDK with `dotnet add package Anthropic`, and replace the contents of `Program.cs`. The file opens with two directives, `using Anthropic;` and `using Anthropic.Models.Messages;`, and it prints each text block of the reply with `Console.WriteLine(textBlock.Text)`:

```csharp
using Anthropic;
using Anthropic.Models.Messages;

var client = new AnthropicClient();

var message = await client.Messages.Create(new MessageCreateParams
{
    Model = Model.ClaudeOpus5_6,
    MaxTokens = 1000,
    Messages =
    [
        new UserMessageParam { Content = "Give me a tip for learning chess." },
    ],
});

foreach (var block in message.Content)
{
    if (block.TryPickText(out var textBlock))
    {
        Console.WriteLine(textBlock.Text);
    }
}
```

Execute it with `dotnet run`.